"Omnichannel Customer Support - Chatway" is a plugin listed in the Claude marketplace. Its stated purpose is managing omnichannel customer support in Claude with Chatway. Omnichannel here means that conversations from several channels, namely website live chat, WhatsApp Business, Facebook Messenger, Instagram DMs and email, are handled together. The plugin's marketplace page is at https://claude.com/marketplace/plugins/chatway-customer-support.